The `/pause` endpoint for scheduled deployments in Claude Managed Agents (beta), operation name PauseDeployment, holds back the triggers that a deployment's cron schedule would otherwise fire:

```
POST /v1/deployments/{deployment_id}/pause
```

Two properties define it. First, a pause can be undone, with UnpauseDeployment as the way back. Second, it affects only scheduled triggers, so manual runs of the deployment remain allowed the whole time it is paused.